**Q: The claude-automation-recommender skill guards `.env` files with PreToolUse hooks and not PostToolUse ones, right?**

Yes. Hooks are automatic actions tied to tool events in Claude Code, and the claude-automation-recommender skill from the claude-code-setup plugin uses the PreToolUse type for its protective suggestions. There are three. When `.env` files are present, it recommends a PreToolUse hook that blocks `.env` edits. When lock files are present, it recommends one that blocks lock file edits. For security-sensitive code, it recommends a PreToolUse hook that requires confirmation. The skill is read-only, so it proposes these hooks without writing them; you implement them yourself or ask Claude separately to help build them.